# Troubleshooting Stalled Claude Code Adoption

These entries are for the champion, meaning the engineer who is encouraging a team to use Claude Code.

**Symptom: colleagues are curious, but few have tried it.**
The likeliest cause is that they do not know where to start, which is the most common reason adoption stalls. Pointing them at more documentation tells them what is possible. What gets people to a first attempt is an example from a colleague they trust, built on the same codebase, workflows and constraints. Make your own experience visible.

**Symptom: people ask how you did something, then never follow up.**
Check what you sent back. A general description leaves a gap between curiosity and a first successful use, and most adoption efforts stall in that gap. Reply with the actual prompt you gave Claude Code. A concrete, runnable example can be applied directly to the colleague's own task.

**Symptom: activity drops whenever you are busy with other work.**
Adoption currently depends on you alone, which makes it fragile. Establish a small number of lightweight, recurring habits, for example a dedicated channel or a weekly thread. Adoption carried by shared habits continues to compound without your attention.

**Symptom: your calendar is filling with walkthrough requests.**
Pairing and walkthroughs are optional. Keep them for colleagues who are genuinely blocked, and offer the Quickstart link before you schedule any time. The suggested allowance for this activity is 0–30 minutes per week.